# How to Handle `resultType` in an MCP Client

A Model Context Protocol (MCP) server implementing specification 2026-07-28 answers a successful operation with a result response, which MUST repeat the request's ID and contain a `result`:

```typescript
{
  jsonrpc: "2.0";
  id: string | number;
  result: {
    resultType: string;
    [key: string]: unknown;
  };
}
```

Results are polymorphic. The object can have any JSON structure, and the mandatory `resultType` string tells the client how to parse and handle it.

1. **Build the supported set.** Start with the core protocol's values, then add those of supported extensions that are advertised via capabilities. Extensions MAY define extra `ResultType` values.
2. **Default a missing field.** Servers on earlier protocol versions do not send `resultType`, so an absent value MUST be read as `"complete"`.
3. **Reject unknown values.** Anything the client does not recognize MUST be considered invalid.
4. **Branch on the value.** With `"complete"`, the request succeeded and the result holds the final content. With `"input_required"`, the request is incomplete, and the result contains an `InputRequiredResult` object describing the additional information needed.

In plain TypeScript, without any SDK:

```typescript
function readResultType(
  result: { [key: string]: unknown },
  extensionTypes: string[]
): string {
  const supported = new Set(["complete", "input_required", ...extensionTypes]);
  if (!("resultType" in result)) return "complete";
  const type = result.resultType;
  if (typeof type !== "string" || !supported.has(type)) {
    throw new Error("Invalid resultType");
  }
  return type;
}
```

Absent and unrecognized are handled in opposite ways: the first counts as complete, and the second is invalid.